Even a class that cares only about screen sharing has to supply every required callback in the Zoom Video SDK on Windows. Empty overrides are how the Zoom plugin's `ScreenShareManager` example fills the gap for `onSessionJoin`, `onError`, `onUserJoin`, `onUserLeave` and the two status callbacks shown here:

```cpp
void onUserVideoStatusChanged(IZoomVideoSDKVideoHelper*, IVideoSDKVector<IZoomVideoSDKUser*>*) override {}
void onUserAudioStatusChanged(IZoomVideoSDKAudioHelper*, IVideoSDKVector<IZoomVideoSDKUser*>*) override {}
```

The requirement comes from the base class that the example derives from, `IZoomVideoSDKDelegate`.